# Reading an MCP Inspector load-test summary

The MCP Inspector can call a server's tool repeatedly and concurrently, from its web client, its CLI or mcpdo, and it ends each run with one summary. This is the JSON form of a 30-second run against a tool named `search`:

```json
{
  "tool": "search",
  "concurrency": 20,
  "durationMs": 30000,
  "requests": 41210,
  "ok": 41187,
  "toolErrors": 0,
  "errors": 23,
  "errorRate": 0.0006,
  "elapsedMs": 30012.4,
  "throughput": 1373.12,
  "okThroughput": 1372.35,
  "latencyMs": {
    "min": 2.1, "mean": 14.5, "p50": 12.9, "p90": 22.4,
    "p95": 30.7, "p99": 61.3, "p999": 140.2, "max": 212.8
  },
  "errorLatencyMs": {
    "min": 30001.2, "mean": 30003.1, "p50": 30002.9, "p90": 30004.1,
    "p95": 30004.6, "p99": 30004.8, "p999": 30004.8, "max": 30004.8
  },
  "errorMessages": [{ "message": "Request timed out", "count": 23 }],
  "toolErrorMessages": []
}
```

Success and failure are kept apart throughout. Failure itself comes in two kinds. When the tool ran and its result carried `isError: true`, the call is counted in `toolErrors`. When no result came back at all, as with a protocol error, a request timeout or a dropped connection, it is counted in `errors`. The `errorRate` field adds the two, divides by `requests` and rounds to four places.

Latency is timed for each call on the client, in milliseconds, and reported in two objects with the same eight fields: `min`, `mean`, `p50`, `p90`, `p95`, `p99`, `p999` and `max`. Successful calls feed `latencyMs` and failed calls feed `errorLatencyMs`. The separation stops failures that return instantly from making a struggling server look fast. If one group has no calls, its field is `null`.

The two rate fields follow the same split. `throughput` is completed calls per second whatever their outcome, and `okThroughput` is successful calls per second.